**Pull request review: settings for a Claude Haiku 5.5 data-cleaning agent**

The change adjusts an agent that calls Claude Haiku 5.5 through the Messages API. Its prompt grows by at most 6,000 tokens between requests.

| Setting | Before | Proposed |
| --- | --- | --- |
| Threshold compaction `trigger` | 90,000 | removed (default) |
| `max_tokens` | 8,000 | 8,000 |
| Message threads (beta) | off | on |
| `cache_control` | on every request | removed |

**On `trigger`: blocking.** Threshold compaction shrinks the conversation once it reaches the trigger size, and the default is 150,000. Claude Haiku 5.5 bills every token of a request at 5 times the price, output included, once the prompt passes 100,000 tokens, and cache reads and writes count toward that size. Keep the value a little below 100,000 minus the largest growth, which here means under 94,000. Anthropic's internal test with 10,000-token turns found 90,000 to be 70% cheaper per request than the default. Compacting between tasks is the other way to stay under the line.

**On `cache_control`: blocking.** Threads stop the conversation from being resent while a thread lasts, which shortens time to first token. The model still reads the whole conversation, so cost does not fall. Restore `cache_control` on every request.

**On threads: question.** Threads don't support compaction on demand or most context editing. On the Claude API, Claude Platform on AWS and Claude in Microsoft Foundry they accept one form of threshold compaction. Has anyone confirmed that ours is that form?

**On `max_tokens`: suggestion.** Our logs show attempts ending with `stop_reason: max_tokens`. Raise the cap to 64,000. In Anthropic's internal, directional tests, just 7 of about 18,000 turns were longer, and cost per solved task did not go up.